A volunteer writes Ruby scripts for a community radio station and wants one that turns show notes into short episode blurbs. He has started assembling HTTP requests to the Claude API by hand and is tired of the plumbing.

Anthropic publishes a Ruby SDK for the Claude API as a gem named `anthropic`. One command installs it:

```bash
gem install anthropic
```

The same name loads the library at the top of a script, after which the client class is available:

```ruby
require "anthropic"

client = Anthropic::Client.new
```

With the gem in place, his blurb script can drop the hand-built requests and call `client.messages.create`, passing a model, a `max_tokens` value and the show notes as a user message.